A participant in Anthropic's agent-sdk-workshop may want an agent to do something the supplied tools don't cover, such as posting a Slack notification. The workshop comes with 19 ready-made Agent SDK tools, and anything beyond them is added by writing another Python tool function in the file that holds the originals. That file is the shared tool library, found at `02-breakouts/_shared/tool_library.py` in the repository.